On a long train ride with patchy signal, a developer is wiring Claude into a Rust app that plans allotment garden plantings. He can't remember what a method is called, and he would like to see a whole working program. He also has a note to himself about requests that hang too long.

Most of this is already on his laptop. Once Anthropic's Rust SDK (the `anthropic` crate, in beta) is installed, its source sits under `~/.cargo/registry/src/`. Inside, `api.md` lists every method that the SDK offers, and the `examples/` directory contains complete programs.

For the slow requests he needs a connection. Topics such as timeouts are covered on the SDK's page at `https://platform.claude.com/docs/en/cli-sdks-libraries/sdks/rust.md`.